A surveying company's map-annotation agent worked on Anthropic's cloud sandboxes. On the company's own Linux box, its developer looks under `/workspace` for the agent's skills and finds nothing. For self-hosted workers in the Claude Managed Agents beta, `/workspace` is not the default. Skills are downloaded to `<workdir>/skills/<name>/`, and the working directory is the current directory unless `--workdir` (CLI) or `workdir` (SDK; `Workdir` in Go) says otherwise.

One fix is to match the cloud layout, where skills and repositories live in `/workspace`. The directory must exist before the worker starts:

```bash
ant beta:worker poll --workdir /workspace
```

This assumes `ANTHROPIC_ENVIRONMENT_ID` and `ANTHROPIC_ENVIRONMENT_KEY` are set on the host. If he prefers another working directory, he should update the agent's system prompt so that Claude can locate the skill files.